A game studio's developer has an agent that helps writers plan story arcs over very long chats. She wants those chats to keep going as they grow, and she worries that an automatic summary might lose character names and plot decisions.

Server-side compaction in Anthropic's API fits this need. Compaction distills the context window into a high-fidelity summary. As covered in the Claude Cookbook on context engineering, published March 20, 2026, it produces a compaction block, and her application serializes that block back to keep the long conversation going.

She also has control over what the summary retains. The default compaction prompt can be replaced with her own, written to preserve what the agent needs, which here means characters and settled plot points. To check the result, she can probe what survives the summary by asking questions about details from early in the chat.